The `MIGRATION.md` guide in `anthropics/anthropic-sdk-python` supplies three things for the Anthropic Python SDK upgrade from 0.x to 1.x. It lists the breaking changes, each with before and after code. It states the new minimum Python version. It also gives the command that performs the upgrade. Together these cover what the move involves: code that may need edits and a changed Python version requirement.